The third parameter of a middleware callable belongs to the Anthropic PHP SDK. On every call, the SDK fills it with the request's `Anthropic\RequestOptions`, after the request and `$next` (the closure that continues the chain). A callable that declares a third parameter for some other purpose has to be rewritten before it is registered in the `middleware` request option. When you want the options, declare the parameter like this:

```php
function (RequestInterface $request, \Closure $next, ?RequestOptions $options = null): ResponseInterface {
    return $next($request);
}
```